**`CronList` output in the Claude Agent SDK for TypeScript**

`CronList` returns the scheduled cron jobs in a `jobs` array. It covers durable jobs read from `.claude/scheduled_tasks.json` and session-only jobs from the current session. Each job has `id`, `cron`, `humanSchedule` and `prompt`, and may have `recurring`, `durable` and `nextFireAt`. A session-only job carries `durable: false`, and a job read from disk omits `durable`. The `nextFireAt` field requires TypeScript Agent SDK v0.3.299 or later and Claude Code v2.1.299 or later.

```typescript
type CronListOutput = {
  jobs: {
    id: string;
    cron: string;
    humanSchedule: string;
    prompt: string;
    recurring?: boolean;
    durable?: boolean;
    nextFireAt?: number;
  }[];
};
```